**If someone asks "What happened with INC-2023-Q4-011?", won't a keyword search just match every chunk that has "what" or "with" in it?**

BM25 (Best Match 25), a lexical search algorithm for retrieval-augmented generation (RAG), doesn't treat all words equally. It identifies "INC-2023-Q4-011" as a rare and therefore important term, and ranks documents containing it much higher than documents that share only common words with the query.

In Anthropic's Claude with Google Cloud's Vertex AI course, the query about this incident failed with semantic (meaning-based) search alone, which returned a Financial Analysis section in place of the wanted Software Engineering section. Run through BM25, the same query gave much better results, prioritizing the sections that actually contain the ID.